Claude Marketplace purchases and linked billing are two payment options for partner products, and both can draw on an Anthropic commitment. They differ in what the money pays for. In a Marketplace purchase, the commitment goes toward the partner's product itself. With linked billing, Anthropic bills the customer's Claude Platform organization directly for the Claude usage that happens inside that product, and any subscription the product charges is billed separately.